Lena runs a small yoga studio's booking widget inside Claude. Needing a shared sandbox address for her OAuth sign-in, she typed in a friendly name, `yogastudio.claudemcpcontent.com`, and Claude on the web showed an error in place of the widget.

Her widget is an MCP App, and the field she filled in is `_meta.ui.domain` on the app's resource. Claude accepts only one value there, in this exact form:

```
{hash}.claudemcpcontent.com
```

Here `{hash}` is the first 32 hexadecimal characters of the SHA-256 digest of the full connector URL. A name she invents fails, and so does the whole untrimmed digest. Lena should hash the exact URL configured for her connector in Claude, including scheme, path, and any trailing slash, keep the first 32 hex characters, and append `.claudemcpcontent.com`. This works only for remote connectors, since local stdio servers have no URL to hash.